Setup of the Claude Code self-hosted Agent Proxy (public beta) has four stages, done in this order:

1. Update every runner in the self-hosted environment before issuing that environment's first Agent Proxy key.
2. Set up the proxy on a VM of its own.
3. Point the runners at the proxy, and replace them under the runner egress rule, which limits the outbound destinations a runner can reach.
4. Check that the runners use the proxy.

Runners are the machines or pods on which the environment's sessions run.